**`tool_result` blocks go back in one user turn (Claude Sonnet 5.5, Python SDK)**

A `tool_result` block carries the output of a tool that Claude asked to run. In a tool-use loop with extended thinking on Claude Sonnet 5.5, every `tool_result` that answers one assistant turn is collected into a list and sent as the content of a single `user` message. That message is appended after the assistant turn and before the follow-up request. The assistant turn itself, thinking blocks included, must be kept exactly as received.

```python
# Anthropic Python SDK; full_conversation is the message history
full_conversation.append({"role": "assistant", "content": response.content})
# tool_results: a list with one tool_result block per tool call
full_conversation.append({"role": "user", "content": tool_results})
```